While filling a warehouse supervisor job, an HR business partner learns that the interviewer asked the candidate about past convictions and about what his last employer paid him. Were those questions allowed? Two checks in the hiring-review skill of Anthropic's employment-legal plugin (repository anthropics/claude-for-legal) cover them.

The ban-the-box check asks whether the jurisdiction or locality restricts the timing or scope of criminal-history inquiries, meaning when an employer may ask and how much it may ask. The salary-history check asks whether the jurisdiction restricts asking about prior salary or relying on it. Relying is part of the question, so the partner should consider how the offer's figure was set as well as what was said in the interview. The skill tells Claude to research current salary-history rules and recent amendments, cite primary sources, and verify currency.